**Running mod code on a Claude Code event, or only on some occurrences of it**

To make JavaScript in a Claude Code mod (a plugin with hook code) react to an event, call `on` with the event name and a handler. To narrow it to one command or one kind of component, place a filter object between the two:

```javascript
on('session.start', async ($, e, next) => { /* ... */ })
on('command.run', { command: 'hello-tabs' }, async ($) => { /* ... */ })
on('ui.render', { component: 'Pane' }, async ($, e, next) => { /* ... */ })
```

The `on` function arrives as the argument of `register(on)`, which the mod's code file exports.